One item has been bouncing around a newspaper's task queue all night. Its call to Anthropic's Compliance API returns the same 500 every time, and the hand-rolled HTTP client dutifully requeues anything in the 5xx range.

The response itself says to stop. When a failure is deterministic, a 500 from the Compliance API carries this header:

```http
x-should-retry: false
```

Retrying such an error fails identically on every attempt, however long the client waits. The Anthropic SDK honors the header automatically. A generic HTTP retry library that retries every 5xx does not get that behavior for free, so the newspaper's client needs a check that suppresses the retry when `x-should-retry` is `false`. A 500 without that header value is transient and can still be retried with backoff. For escalation to support, the client should keep the `request-id` header value.